# Four questions about the redirect back from auth.claude.com

These answers apply to Sign in with Claude, a Beta Service whose endpoints, parameters and behavior can change. The callback is the request that the user's browser makes to your redirect URI once the user has answered Claude's approval page.

**What arrives at my redirect URI?**
An approval produces three query parameters: `code`, which is a one-time authorization code, `iss` and `state`. A refusal replaces the code with an error and keeps the other two:

```text
https://app.example.com/claude/callback?error=access_denied&error_description=the+user+declined+the+request&iss=https%3A%2F%2Fidentity.anthropic.com%2Fusers&state=RANDOM_STATE
```

**The browser came from `auth.claude.com`. Is that the value to expect in `iss`?**
No. The `iss` parameter names the issuer of the sign-in, which is a different address from the host that sends the redirect. URL-decode the parameter and require exactly `https://identity.anthropic.com/users`. A handler that expects `https://auth.claude.com` would turn away every real sign-in.

**Can my error page say "You declined the request" when I see `access_denied`?**
That message can be wrong. The same `access_denied` value comes back when a person can't approve the request, so it doesn't prove a refusal. Whenever `error` is present, stop and tell the user that the sign-in didn't complete.

**May I queue the code and redeem it later?**
The code works once and expires after 5 minutes. Exchange it for the ID token, the signed JWT that identifies the user, as soon as the callback passes its `state`, `iss` and `error` checks.